**Worked example: a QuickBooks forecast that becomes a monthly run**

Suppose a business owner has QuickBooks connected and asks, "Will I make payroll next month?" The request triggers cash-flow-snapshot, the skill in Anthropic's Small Business plugin (GitHub repository anthropics/knowledge-work-plugins) that produces a 30/60/90-day cash flow forecast. The steps below follow the skill's instructions.

1. Claude pulls the accounts payable (AP) aging summary, and the overdue amount is negative. The skill anticipates this: by its account, QuickBooks nets vendor credits into the summary's buckets, which can push the overdue figure below zero.
2. Next, the profit and loss (P&L) summary shows expenses of zero, yet the report holds real expense rows. This is the other QuickBooks trap that the skill names.
3. Neither summary figure goes into the answer as it stands. The skill requires reading `shared/quickbooks-report-traps.md` ahead of quoting any QuickBooks summary total, and its fix is to total the rows or use the detail call.
4. The forecast is delivered, and the owner says it was helpful. That is the condition for the skill's scheduling offer, which is made once:

```
Want this monthly, a few days before month end? That's when it's most useful,
and it's the same forecast you just got.
```

5. If the owner accepts, the monthly preset applies, giving a cash heads-up before the month turns. The owner has no extra command to learn, as scheduling belongs to cash-flow-snapshot itself. If the owner declines, the offer has been used and Claude is not meant to make it again.